# Recipe: a helper that returns Claude's reply and one response header (TypeScript SDK)

**Goal.** Make one Messages API call with the Anthropic TypeScript SDK and keep both the parsed message and a header from the HTTP response.

```typescript
import Anthropic from "@anthropic-ai/sdk";

const client = new Anthropic();

async function askWithHeader(prompt: string, headerName: string) {
  const { data: message, response: raw } = await client.messages
    .create({
      max_tokens: 1024,
      messages: [{ role: "user", content: prompt }],
      model: "claude-opus-5-6"
    })
    .withResponse();
  return { content: message.content, header: raw.headers.get(headerName) };
}

const result = await askWithHeader("Hello, Claude", "X-My-Header");
```

**Why `.withResponse()`.** The method delivers `data`, the parsed message, next to `response`, the raw `fetch()` `Response`. It finishes reading and parsing the body first. Its sibling `.asResponse()` would return once a successful response's headers arrived and leave parsing of the body to the helper.

**Variations**

- *Adding `stream: true`, or downloading a file:* `.withResponse()` no longer consumes the body, and `data` holds the unread stream or `Response`.
- *Switching to `client.messages.stream()`:* this helper doesn't return an `APIPromise` (the promise type of most SDK methods), so `.asResponse()` is not available. Call `.withResponse()` on the stream to read headers.
- *Switching to `client.beta.messages.toolRunner()`:* it returns no `APIPromise` either. Use SDK middleware for the headers.
- *Setting request headers:* these go in the second argument of `create()`. The `anthropic-version` header needs no entry, because the SDK fills in the API version for its major version. Overriding it with `{ headers: { "anthropic-version": "My-Custom-Value" } }` works for a single request, but incorrect types and other unexpected or undefined behavior in the SDK might follow.